Peter Nolan, Head of Asset and Wealth Management at Anthropic, said in August 2026 that "Claude can reason through risk positions, explain daily changes, and carry what it learned into the next question." His comment concerned the digital risk analyst Anthropic was co-developing with the investment firm Millennium. Nolan also said Millennium's risk managers will use frontier intelligence to deliver automated recommendations, with the goal of saving time.